**`Shift+Left` and `Shift+Right` in Claude Code's `/btw` overlay**

`Shift+Left` and `Shift+Right` step between the current answer and your earlier ones in the `/btw` overlay, where the Claude Code terminal shows side question answers. `Shift+Left` goes to older answers and `Shift+Right` comes back toward the current one. For terminals that don't report `Shift` with arrow keys, `[` and `]` do the same job. `Tab` and `Shift+Tab` cycle through the same answers. These keys require Claude Code v2.1.257 or later.